**Q: Our customer resells a Claude-powered app to about 200 businesses and wants EFS for its own team. Do I create 200 user profiles?**

Two are what you use, and you record which is which. On Claude Platform, the first user profile is for internal use: the onboarding steps set it up for that use only, and its requests go through a workspace with Enterprise Frontier Safeguards (EFS) on. The second profile carries requests from your customer's own customers, sent through the workspace without EFS. All 200 businesses are treated together as one customer without EFS, so that second profile stays unmarked. If Access Transparency is on for that workspace or your organization, ask your Anthropic account team first, because Anthropic can refuse those requests.